**`isSynthetic: true` and the echoed `uuid`**

A message sent with `isSynthetic: true` through the TypeScript Agent SDK starts a turn that answers it at first, so `user_message_uuid`, the field echoing the answered message's `uuid`, names the synthetic message. That can change mid-turn. If Claude Code picks up one of your regular messages (one without `isSynthetic: true`) between tool calls, the turn answers the picked-up message from that point on. Echoing a synthetic message's `uuid` needs Agent SDK v0.3.265 or later, and older versions echo nothing on synthetic turns.